Hosting the tool side of managed-agents sessions yourself involves polling an environment for work, preparing a workdir and skills per session, executing tools, and keeping each work item alive until its session ends. Anthropic's Go SDK bundles all of this in one worker: `Run` covers the whole cycle including polling, and `HandleItem` covers one item that was claimed beforehand. The constructor is `NewEnvironmentWorker`, imported from `github.com/anthropics/anthropic-sdk-go/v2/lib/environments`.

```go
worker := environments.NewEnvironmentWorker(client, environments.EnvironmentWorkerOptions{ /* ... */ })
worker.HandleItem(ctx, environments.HandleItemOptions{ /* ... */ })
```